**I always pass `system` to the Claude API as a plain string, and I thought it had to be one. So where would a cache marker even go?**

`system` can also be a list of content blocks, and that form is the one that carries the marker. Prompt caching, which spares the API from reprocessing the same prefix on each call, uses a breakpoint: you add `"cache_control": {"type": "ephemeral"}` to a content block. For a system prompt, put the string in a text block and add the breakpoint there. In Python:

```python
def cached(block):
    return {**block, "cache_control": {"type": "ephemeral"}}

system = [cached({"type": "text", "text": system})]
```

The result is `[{"type": "text", "text": system, "cache_control": {"type": "ephemeral"}}]`, which sets the breakpoint at the end of the system prompt. Anthropic's latency optimization cookbook builds this list when caching is wanted and sends the plain string otherwise.